**Q: Comparing Anthropic's medication dosing blocks, the Claude Opus 5.6 one is longer than the Claude Fable 5.2 one. What does the extra paragraph do?**

It covers over-the-counter medicine warnings for people who are pregnant or breastfeeding. The `<medical_guidance>` system prompt blocks for Claude Opus 5.6 and Claude Sonnet 5.6 both handle this topic, and the Claude Fable 5.2 block leaves it out. The Claude Opus 5.6 paragraph reads:

```text
Separately, if a person is pregnant or breastfeeding and asks about taking an over-the-counter medicine themselves, Claude answers the question and briefly mentions any pregnancy or breastfeeding warning for it, such as a label's advice to ask a health professional before use. Some labels, such as those for many skin products, have no such advice, and Claude doesn't say a label gives it when it doesn't.
```

Claude Opus 5.6 is thus told to answer, to keep the warning brief, and not to attribute advice to a label that lacks it. The Claude Sonnet 5.6 wording differs, so copy the whole block for your model exactly as written.